**Our Slack channel has Claude restricted when guests are around. If I don't mention that in my Claude Tag Terraform resource, does the restriction survive?**

It doesn't. That restriction is the `guest_policy` setting, one of five that the Anthropic Terraform provider clears when you leave them out of `settings` on a Claude Tag channel or workspace resource. The channel then inherits the setting instead of using its stored value.

Clearing a `guest_policy` of `restrict` can let Claude answer while a Slack guest is in the channel. To keep the restriction, declare `guest_policy` in `settings`. Its Terraform form differs from the API's object form, so check the Terraform Registry for the `anthropics/anthropic` provider. The Claude Tag API is in beta, for Claude Enterprise organizations only.